**Q: I turned on M&A in the corporate-legal setup but had no sample documents ready. What will the wrap-up tell me?**

The closing summary of the cold-start-interview skill in Anthropic's claude-for-legal corporate-legal plugin lists your active modules and flags thin or ambiguous answers worth revisiting. Because M&A is active and you supplied no seed documents, it asks you to send your diligence request list and a prior issues memo when you have them, so the diligence structure and memo format sections can be updated. For new deals, it points to this command, which adds deal-specific context on top of your house approach:

```
/corporate-legal:cold-start-interview --new-deal
```

It also names the available M&A skills: diligence extraction, deal team summaries, material contracts schedule, closing checklist and post-closing integration.